**Burstiness and the Claude prompt cache: why the average gap misleads**

A cached prompt prefix in the Claude API lives for a time-to-live (TTL), and each read refreshes the entry. Whether a request hits therefore depends on one quantity: the time since the request just before it. A gap no longer than the TTL is a hit.

Consider two services that each send twelve requests over a span of 22 TTLs, so both have an average gap of two TTLs. The first spaces its requests evenly, and every gap exceeds the TTL, so nothing hits. The second sends three tight bursts of four requests. Only the first request of each burst misses, giving nine hits out of twelve, or 75%. Comparing average gap to TTL predicts the same outcome for both services because it discards burstiness.

Two estimators do better when no usage data exists. The first needs logged request timestamps: sort them, step through, and count each gap that is less than or equal to the TTL. Repeating this walk for every TTL the platform offers yields one hit rate per duration, and the difference between them is the most a longer TTL could gain on that traffic.

The second needs only aggregate volume. Treating arrivals as a Poisson process gives hit rate ~ `1 - e^(-lambda·TTL)`, with lambda in requests per second:

| lambda·TTL | Approximate hit rate |
|---|---|
| 0.5 | 39% |
| 1 | 63% |
| 2 | 86% |
| 3 | 95% |

Both services above have lambda·TTL near 0.5, so the formula returns about 39% for each. The timestamp walk, which sees the actual spacing, tells them apart.